After a three-day trade show, the maker of a wedding seating planner is left with dozens of booth demos mixed in among real customer runs. The developer wants the demos gone. The planner is built on Claude Managed Agents (beta), in which every demo was a session, meaning one run of an agent with its own ID. A session is removed by sending an HTTP DELETE to its URL:

```bash
curl -X DELETE https://api.anthropic.com/v1/sessions/$SESSION_ID \
  -H "Content-Type: application/json" \
  -H "x-api-key: $ANTHROPIC_API_KEY" \
  -H "anthropic-version: 2026-10-21" \
  -H "anthropic-beta: managed-agents-2026-04-01"
```

The request has no body, and it sends the common Managed Agents headers, including `anthropic-beta: managed-agents-2026-04-01`. A GET to the same URL retrieves the session's details, so the developer's cleanup script can look at each demo before passing its ID to the delete call.